Environments listed by the Anthropic Terraform provider come in two types, Anthropic Cloud and self-hosted. For the cloud type, the network configuration policy is under `items.config.cloud.networking` and the package manager configuration is under `items.config.cloud.packages`. The self-hosted type appears as `items.config.self_hosted`, for which no attributes are listed. Both types are nested inside `config` on each item of `anthropic_beta_environments`.